A pull request can end up without a completed review from Code Review in Claude Code in two ways that the **Claude Code Review** check run labels differently. A review that didn't finish gets the title **Code review failed** or **Code review timed out**. A review that never ran can show **Code review declined**. In that second case the next step is the summary on the check run, which may name a budget or spend limit as the cause.